**Writing a rollback runbook: what has to be true for the Claude Tag API to restore a plugin we removed from our Bundles?**

Two things. Your organization must have no restriction on changes, and the plugin must still pass the conditions for adding plugins.

If `not_available` settings or group settings stand in the way, you might have to clear them, which can expose the plugin to more members. Order the runbook like this:

1. Record the plugin's `not_available` and group settings.
2. Clear the ones that block it.
3. Add the plugin back to every Bundle with Update Bundle Plugins, sending each Bundle's full list.
4. Restore the recorded settings once all Bundles have it.

The Claude Tag API is a beta limited to Claude Enterprise organizations.